A youth soccer coach, Darnell, asks Claude to "make a spreadsheet of the season schedule" and receives a file to download. He then uploads it to Google by hand so parents can see it. Claude did what the wording implied: a request for a document that doesn't mention Google produces a local, downloadable file.

Claude's Google Docs, Sheets, and Slides connectors can create the file in Google directly. Darnell gets that result by naming the format, asking for a Google doc, a Google sheet, or a Google Slides deck. For him, "make a Google sheet of the season schedule" does it. Pasting a link to an existing Google file is the other route, useful when last season's sheet only needs updating.